Joe Stych, Head of Product Marketing at Zapier, said he connected Claude Cowork to Zapier's homepage, a custom skill with its PMM (product marketing) guidelines, and internal tools through MCP so it could pull from Slack threads and Glean searches. Claude generates an HTML mockup from new positioning, and in his words, "After 15 minutes I'm sharing it with our team to build on." Anthropic's guide "Deploying Claude across your organization" calls the skill "a Level 2 asset doing Level 4 work," since the team's PMM context travels with it and anyone on the team can pick it up.